**Stage 1 and Stage 2 of Attack-Surface Analysis Compared**

The attack-surface-analysis skill in Anthropic's Claude Security plugin for Claude Code runs as a pipeline, and its second stage, the Early Reachability Audit, maps code reachable before authentication, without victim action, or before a required protocol transition. The first two stages differ in how they treat configuration.

| | Stage 1 | Stage 2 (Early Reachability Audit) |
|---|---|---|
| Configuration covered | What the default configuration exposes | Independent of configuration |
| Role of stage 1's entry points | Its inventory | Leads to re-verify |

When a stage-1 handoff exists, stage 2 first checks the pin. The pin is given in the audit's starting instructions, it is recorded, and every reachability claim is relative to it. The handoff's pin is compared with the audit's own before anything else in the handoff is used.

Inherited entry points are then treated as leads, not inventory. Each one is re-verified against the code, and the list is extended to entry points that exist only under some configuration, such as a listener that an option starts. The full stage-2 list spans network listeners with their message handlers, IPC endpoints, inputs processed automatically on arrival, and, for client or agent software, paths that run on receipt with no victim action.

The wider scope follows from a rule fixed for the whole audit: a branch gated by configuration is takeable. Stage 2 writes down which options must be set to reach a path and never prunes the path because a default leaves it off. One limit applies. The recorded options must be acceptable to the program simultaneously, so a path needing a combination that the program rejects counts as unproven and stays out of the inventory.